**Data sent to GitHub or other services from Claude Code commands**

A shell command started by Claude Code can push to GitHub or call a third-party service using whatever access the developer has, and data sent that way falls outside the organization's Business Associate Agreement with Anthropic. This holds on Claude Enterprise even in a HIPAA-ready organization. GitHub and cloud provider credentials stay available to shell commands, hooks, and MCP servers, because the HIPAA configuration (unified or earlier) doesn't strip them as it does Anthropic credentials.